Is control over tool calls in Claude Managed Agents limited to the built-in tools? It is not. A call to an MCP tool or to a custom tool that you defined is governed in the same way as a call to a built-in tool such as bash. For each call, settings determine whether it goes through as allowed, pauses for your approval, or gets checked by the server. Those settings are the permission policies.